Without a Secure Enclave, a machine cannot perform Apple's App Attest, and the Simulator cannot perform it either. A developer iterating there with the beta Claude for Foundation Models Swift package needs another way to authenticate to Claude, and that way is a Developer API key passed through `.apiKey`. Treat it as a development tool, since a key that ships inside an app can be pulled out by anyone. For runs on a physical device, change the credential to `.appAttest(clientID: "clid_...")`.

```swift
let simulatorModel = ClaudeLanguageModel(
  name: .sonnet5,
  auth: .apiKey(ProcessInfo.processInfo.environment["ANTHROPIC_API_KEY"] ?? "")
)
```